# Worked example: an at-home Agent Battle setup on Linux

Suppose a participant clones anthropics/cwc-workshops on a Linux machine to practice Agent Battle, the workshop in which a Claude Managed Agent drives a Minecraft bot, and types `/cwc-setup` in Claude Code. That command, stored in `agent-battle/.claude/commands/cwc-setup.md`, makes Claude responsible for the dependencies, server, bot and relay, with the aim of reaching `▸ ready` while the participant does no manual debugging. The setup runs in SOLO mode, with a local event server and one quick-tunnel. Here is what the command's playbook prescribes for a hypothetical series of errors, each followed by another run of `./setup.sh`.

1. `java not found` appears. The Linux fix is `sudo apt install openjdk-21-jdk`; a Mac would need `brew install openjdk@21` and a symlink of its `openjdk.jdk` into `/Library/Java/JavaVirtualMachines/`.
2. The server fails, and `/tmp/mc-server.log` shows `Address already in use`. A stale Java process is holding port 25565, and CLAUDE.md covers it under "Killing leftovers". Had the log said `Unsupported class file`, Java would be too old and 17+ would be required.
3. The bot fails with `ECONNREFUSED` in `/tmp/mc-bot.log`. The server is not up yet, so the fix is a 10-second wait. The other usual message, `Cannot find module`, points to an incomplete npm install.
4. `event server failed` follows. After reading `/tmp/event-local.log`, the usual fix is `(cd event && npm install)`.
5. `tunnel failed` comes last. This is a transient cloudflared issue that a re-run addresses; a zero-byte `/tmp/cloudflared` gets deleted so `tunnel.sh` downloads it again.

Once setup succeeds, Claude points the participant to the bot's camera at `http://localhost:8088/view` and to the `AGENT = dict(...)` block in `my_agent.py`, and mentions `/cwc-fix` for later breakage.